# Code review: a Claude Code settings file

**Submitted `settings.json`:**

```json
{
  "disableAutoMode": true,
  "defaultMode": "acceptEdits",
  "permissions": {
    "allow": ["mcp__*__get_*"],
    "ask": ["Bash"]
  }
}
```

**`disableAutoMode` has the wrong type.** The key takes the string `"disable"`, so replace the Boolean. It is unset by default, and you may write it at the top level or as `permissions.disableAutoMode`.

**`defaultMode` is misplaced.** It nests under `permissions`. Its neighbors there include `allow`, `ask`, `deny`, `additionalDirectories`, `blockReadsOutsideWorkingDirectories`, `blockWritesOutsideWorkingDirectories`, `denyInsteadOfPrompting`, `disableBypassPermissionsMode` and `disableAutoMode`.

**The MCP allow rule puts `*` in the server name.** An allow rule for MCP tools accepts the wildcard only in the tool name, after the `mcp__<server>__` prefix. Name the server, as in `mcp__github__get_*`.

**The bare `Bash` ask rule is wider and weaker than it looks.** The pull request says the aim is a prompt before pushes. `permissions.ask` is the right array, and any settings file can hold it. Matching tool uses prompt even under `acceptEdits` or `bypassPermissions`, which would otherwise approve them. A bare `Bash` covers every command, though, and with sandbox auto-allow, sandboxed commands can skip it. Use `Bash(git push *)`. Two behaviors remain after that change. A session in `dontAsk` mode denies the matching command and shows no prompt, and a `PermissionRequest` hook or a mod can still let it run without approval.

**Suggested version:**

```json
{
  "permissions": {
    "allow": ["mcp__github__get_*"],
    "ask": ["Bash(git push *)"],
    "defaultMode": "acceptEdits",
    "disableAutoMode": "disable"
  }
}
```